What drives the view/window render state in a Zoom Video SDK macOS app, and where do SDK events go? In the architecture that the partner-built Zoom plugin for Claude lays out, both questions lead to the same component. Events leave the SDK as a delegate/event stream and return to the component that called the SDK, and that same component drives the render state for views and windows. The plugin, found in Anthropic's knowledge-work-plugins GitHub repository, names it the Session Coordinator.